**Q: Experienced p5.js user here. I take it `templates/generator_template.js` in the algorithmic-art skill is a catalog of ready-made patterns that Claude picks from and ships as a .js file?**

Neither part holds. The algorithmic-art skill in Anthropic's anthropics/skills repository describes `templates/generator_template.js` as a reference for p5.js best practices and code structure principles. It shows how to organize parameters, use seeded randomness and structure classes. The skill says explicitly that the file is "NOT a pattern menu", and Claude is told to use its principles to build unique algorithms. As for delivery, the skill's note on this file instructs Claude to embed algorithms inline in the HTML artifact, the single page holding the artwork, and not to create separate .js files.